Employees should start hearing about Claude two weeks before a Claude Enterprise launch, with messages about benefits and use cases. On the day itself they receive an announcement from an executive, a guide to getting started and a schedule of training. The first week afterward brings tips, tricks and pilot users' success stories. From then on, tips go out weekly, newsletters monthly, and business reviews take place quarterly. This sequence is the multi-channel launch communications plan recommended for Claude Enterprise.